An online chess school shows students a side panel with the second opinion that its coaching agent gets from another model. The team plans a model upgrade and assumes the panel will keep filling with text.

That assumption needs checking. In Claude Managed Agents (beta), the second model that an agent consults is its advisor. Some advisor models deliver their full advice to the agent while the client receives only a placeholder. The agent's model and the advisor's model must form a valid pair, and a new agent model might pair only with an advisor of that kind. Upgrading could then leave the agent fully advised and the panel without the text.

Because this code reads the advice, the team should check how advisor consultations work, including the result variants, before changing the agent's model or the advisor's model.